A career coach who works alone wants something free to offer visitors to her site, something that draws in people who might later pay for sessions. She already does much of her planning in Claude and would rather build and adjust the offer there too.

Productised addresses this goal. It is a plugin listed in the Claude marketplace on claude.com under the tagline "AI-Powered Inbound for Claude". According to its listing, Productised lets users create, edit and manage AI-powered lead magnets and outcomes directly from Claude. A lead magnet is a free offer used to attract prospective customers.

The coach would open the Productised page at https://claude.com/marketplace/plugins/productised and select "Add to Claude". By the listing's description, making the lead magnet, changing it later and managing it all happen from Claude.